**Where should Claude Code live when our home directories are on NFS?**

*We mount one NFS home across a bunch of servers. Would switching between the native installer and a per-user npm prefix get the binary off the share?*

Neither one does. A per-user npm prefix is inside the home directory, and so is the native installer's default location, `~/.local/share/claude/versions/`. The location matters because a running Claude Code session keeps reading its executable from disk and crashes if the file becomes unreadable. One way to protect it is to put the binary on each machine's local filesystem. You can do that with a Linux package manager (Claude Code publishes apt, dnf, and apk repositories) or with your own deployment tooling.